Some tools on the Claude API leave the application with nothing to execute and no result to return. For such a tool, the round-trip in which a program sends back a `tool_result` does not occur, because the work happens on the server. One Anthropic-defined tool of this kind is the advisor tool, currently in beta, which adds an advisor model to a request alongside the executor (top-level) model.